**Worked example: a raised goal and a cut-off worker in /math-proof:siege**

Consider an imagined run of `/math-proof:siege`, the multi-agent skill of the math-proof Claude Code plugin, with run directory `DIR`. The judge sub-agent set claim A as the goal, saw it proved, and raised the goal to claim B, which remained open when the rounds ended. The final round number R is at or past ESC_ROUND, the round from which larger waves are allowed, and the closing steps take their FULL form, called the FULL tail.

**Selecting.** By the SELECT BRIEF, the draft's main claim is A, the proved goal. Concrete routes toward B may still be committed to the last wave of full proof attempts. The judge sees three ideas for B, two of them specific constructions and one with nothing concrete. The cap is `{MAX_COMMIT}` routes and fewer is fine, so, assuming the cap allows two, it writes `DIR/r3_q1.md` and `DIR/r3_q2.md`.

**Reading the returns.** The worker on the second query was cut off and left `DIR/r3_q2.partial.md`, containing what looks like a proof. The FINALIZE BRIEF treats those unfinished notes as unverified, so the judge handles the proof as a lead to check, not a result. Had the verify query on the draft been cut off too, its listed gaps would still merit checking, and the lack of a verdict would mean nothing either way.

**Placing the material.** In the FULL tail with R ≥ ESC_ROUND, the brief's `{PARTIALS_FIN}` placeholder is filled. A PROVED special case of B therefore belongs in the body of proof.md, written out in full, as do PROVED reductions and reformulations, the most general first. "Other routes" takes only what was sketched or not pursued, such as the third idea. In the SHORT tail, or with R < ESC_ROUND, the placeholder is empty.